**Plan review: handing a half-finished migration to a Claude Code cloud session**

**The proposal.** "Claude Code is partway through a migration in my laptop's terminal, and the laptop has to shut down tonight. I'll start a cloud session and let it finish. The task uses an MCP server I added at user scope, and the last step logs in through AWS SSO."

**Comment 1: the direction is reasonable.** A cloud session runs in a cloud VM, continues after the laptop closes, and can be checked or steered from any device. It starts from a fresh clone, though. Claude gets what is pushed to the repo, including CLAUDE.md, and nothing that lives only on the laptop.

**Comment 2: this is a new session.** Push what's done, then describe what's left:

```
git status
# push what the task needs
claude --cloud "Finish the migration: the orders and refunds modules remain"
```

**Comment 3: the MCP server won't follow you.** Servers at local or user scope are saved in `~/.claude.json` on your machine. Configuration gaps are closed by committing your own configuration to the repo.

**Comment 4: check outside calls.** The VM's network access is limited by default, so a service that the migration calls may not be allowed.

**Comment 5 (blocking): AWS SSO.** Its browser-based login can't run in a cloud session, and pushing doesn't fix that. The alternative, Remote Control, keeps the session on your machine, but the laptop would have to stay on. While the task needs that sign-in and the computer must shut down, neither option fits. As with a database on a laptop, find a way to leave the computer on.